A developer at a tutoring marketplace serves many schools from one Google Cloud project. She keeps a spreadsheet of which team may spend what, copies rate limits into a config file by hand, and cannot tell which school generated which traffic.

Her project uses Claude Models on Google Cloud (Anthropic managed), which is the Claude API run by Anthropic and reached through a Google Cloud project. It includes administration features that match each of these chores:

* Workspaces can be managed in the Claude Console and through the Admin API.
* User profiles attribute usage to end customers, such as each school.
* The Rate Limits API reads the current limits from code. It is supported for reading limits.
* Spend limits are set in the Claude Console, for the organization and for workspaces.

She can retire the spreadsheet in favor of spend limits and let her service fetch its rate limits.